Hannah manages the product side of a language-exchange app, and in a planning call her engineers used four words she could not map onto the Zoom meetings she knows. The Video SDK skill in the partner-built Zoom plugin (anthropics/knowledge-work-plugins) defines these four key concepts of the Zoom Video SDK.

A Session is a video session, and it is not a meeting. A Topic identifies the session and can be any string the developer picks. A Signature is a JWT used for authorization. The MediaStream controls the audio and video streams.

They come together in code: the app calls `client.join(topic, signature, userName, password)` to enter a session, then `client.getMediaStream()` to obtain the MediaStream, which only works after joining. With it, the app calls `startVideo()` and `startAudio()`.